# Checklist: loading a client toolset through tool search

On the Claude Messages API, `computer_toolset_20260801` and `browser_toolset_20260801` are client toolsets: each is one `tools` entry that expands into a fixed set of member tools. The `defer_loading` flag keeps a tool definition out of the initial system prompt until tool search loads it on demand. Work through these checks when deferring a toolset.

**Is the flag on the members?** Write it inside `configs`, under each member's name. One member's setting looks like this:

```json
{ "javascript_exec": { "enabled": true, "defer_loading": true } }
```

Placing `defer_loading` on the entry itself yields `invalid_request_error`.

**Do all enabled members agree?** The fragment above covers one browser member, and every other enabled member needs the same value. Tool search loads and expands the toolset as one definition, so mixed values are rejected with the same error.

**Can anything surface the toolset?** Once every enabled member defers, only a tool search tool can bring the toolset in, and that tool can't be deferred itself. Declare one in the same request. Tool search is a server tool with no beta header, and it comes in two algorithms released side by side: `tool_search_tool_regex_20251119` and `tool_search_tool_bm25_20251119`. Neither is newer or preferred as a replacement for the other. The undated forms `tool_search_tool_regex` and `tool_search_tool_bm25` are also accepted and point to the latest dated version.

**Where is the cache breakpoint?** `cache_control` marks a prompt-cache breakpoint and, on a toolset, normally sits on the entry. With deferred members, keep it off that entry. The cached prefix excludes deferred definitions, so set the breakpoint on a tool that isn't deferred.